An API key owned by another organization can be valid and still be refused inside a `limited` Claude Managed Agents cloud sandbox (beta). If the refused call targets a vault or a vault credential, the Claude API responds with 403, and the fix is to issue the request from outside the sandbox rather than switch to `unrestricted` networking. The message that identifies this cause opens with `The organization that sent this request is not allowed from this sandbox.`